**I figured the Access Transparency log is just hashes, so access to it reveals nothing. Who can actually read it?**

It holds more than hashes. The log's entry bundles contain its leaves, and each leaf serializes an event's documented fields, so a reader sees those fields.

As for who: the transparency log, a beta part of the Compliance API, has no dedicated permission. Access follows the Activity Feed. Every key that can read your organization's feed can read the full log, entry bundles included, and that applies both to keys issued for your organization and to keys issued for its parent organization. The scope involved is `read:compliance_activities` on a Compliance Access Key. When you list who can see the log, count parent-level keys as well as your own.